Skill usage in the Claude Enterprise Analytics API has a gap for organizations that use customer-managed encryption keys. When a user starts a skill in Claude Code or Cowork by typing a slash command such as `/skill-name`, that use goes uncounted. The same omission affects the Cowork skill counts in user activity. A skill that Claude invokes with no slash command involved remains in the numbers.